**Q: Where do Claude Code hooks get defined, and in what format?**

Hooks, the shell commands that Claude Code runs automatically on session events, are configured as JSON in your settings files. A top-level `"hooks"` object is keyed by event name, such as `"PreToolUse"`. Each event holds an array of entries. In this example the entry has a `"matcher"`, which filters the tools that trigger the hook, and an inner `"hooks"` array listing the commands to run:

```json
{
  "hooks": {
    "PreToolUse": [
      {
        "matcher": "Write",
        "hooks": [
          {
            "type": "command",
            "command": "/path/to/validate-file-path.sh"
          }
        ]
      }
    ]
  }
}
```

This configuration runs the script before Claude's Write tool executes.